Enable, then verify: that is the AWS CLI sequence for federation on an account that will call Claude Platform on AWS. A second AWS account needs its own run, since the setting is per account. If federation is already on for an account, the enable call answers `[ERROR] (FeatureEnabled) ... already enabled`, and that step is finished. To switch federation on, use:

```bash
aws iam enable-outbound-web-identity-federation
```

To confirm the result and read the account's issuer URL, follow with:

```bash
aws iam get-outbound-web-identity-federation-info
```